**Select and multi-select menus in fullscreen rendering**

Select menus in Claude Code's fullscreen rendering, such as `/model` or a permission prompt, choose an option when you click it. Should a click fail to choose the option, click again or use the keyboard. Multi-select menus work differently: clicking an option toggles it, the submit button confirms the choices, and clicking a free-text row lets you type an answer. Fullscreen rendering is a research preview in the Claude Code CLI.